Many self-managed Kubernetes clusters have an issuer URL like `https://kubernetes.default.svc.cluster.local` that is unreachable from outside. Claude Workload Identity Federation (WIF) handles this by accepting pasted keys. Running `kubectl get --raw /openid/v1/jwks` within the cluster returns an object shaped like `{"keys": [...]}`; the entries of that array get pasted, and the outer object does not. The resulting federation issuer looks like this:

```json
{
  "name": "onprem-k8s",
  "issuer_url": "https://kubernetes.default.svc.cluster.local",
  "jwks": {
    "type": "inline",
    "keys": [{ "kty": "RSA", "kid": "...", "n": "...", "e": "AQAB" }]
  }
}
```

This option is the `inline` JWKS source.